`Plugin name "<name>" is reserved: it passes as one of Anthropic's own` is an error from `claude plugin validate`, the Claude Code command that checks a plugin. Three kinds of name trigger it. The first is a name that begins with `claude-`, `anthropic-`, `anthropics-`, or `cc-plugin-`. The second is a name that is exactly `claude`, `anthropic`, `anthropics`, `claude-code`, or `claude-mods`. The third has `official` next to `claude` or `anthropic`, as `official-claude-tools` does. The comparison ignores case, and a run of several separators counts as a single one.